**Q: My understanding is that if I build a workflow in Claude Cowork, my teammates can use it too, and it isn't a throwaway. Is that how Jamf sees it?**

Yes, that matches what Nick Benyo, a software engineer on Jamf's Enterprise AI and Automation team, told Anthropic. He said that anything built in Claude Cowork is reusable by default. In his words, "You’re not writing a one-off script, you’re building a tool anyone on the team can pick up and run." Jamf's engineering team applied this when it began replacing spreadsheets and checklists with guided workflows in Cowork, such as a skill that walks engineers through their performance self-evaluations.